In its Mathematics sequence, the `k12-lesson-differentiation` skill resolves the lesson's standard through the Learning Commons Knowledge Graph tool `find_standard_statement` with these parameters:

```
academicSubject="Mathematics"
jurisdiction="<state>"
```

The `jurisdiction` parameter is added when the state is known from the skill's Step 0 state detection. If the graph then returns a state-specific standard, Claude is to use its code and text verbatim. The CCSS fallback chain, found in rule R3 of the skill's math.md file, applies only if the teacher's state is not known or inferrable.